The backend developers at Tomás's company work with the AWS CLI all day, on a mix of Macs, Linux machines and Windows laptops. He had planned to email them instructions for setting up their AWS login by hand so that Claude could use it.

A named profile, which is an entry in the AWS config file, is the fit for Claude Desktop on 3P with Amazon Bedrock. Setup has three steps:

1. Install AWS CLI v2 on each device.
2. Define the profile in `~/.aws/config` on macOS and Linux, or in `%USERPROFILE%\.aws\config` on Windows.
3. Set `inferenceBedrockProfile` to the profile's name in the managed configuration.

Tomás can skip the email, because he can distribute the config file through his device-management tooling. The developers then don't need to run `aws configure sso`.